**Is it true that people at the IRC say their attention has moved from whether and how to adopt AI toward guiding its use?**

That matches what Banny Attiey said in Anthropic's customer story about the International Rescue Committee (IRC) and Claude Enterprise. Attiey, an IRC Measurement Advisor and the local measurement focal point in Burkina Faso, described the earlier work first: "We've given a lot of thought to the best approaches and options for adopting and integrating artificial intelligence into our workplace." Attiey then named the newer priority: "Now that adoption seems to be moving so quickly, we're focusing on how to better guide its use and ensure its security, reliability, and integrity."